Eval-building and eval hill-climbing are two stages of work on a Claude-powered app, and they come in that order. The first stage leaves the developer with a way to measure the app. The second, reached through `/claude-api hillclimb`, takes that measurement as given and uses it to move a number, such as quality, cost or latency, by changing the codebase and rerunning the eval. Hill-climbing picks up where eval-building leaves off.